**Advisor checks by starting model for Claude Sonnet 5.6**

Advisors get a migration step when Messages API code comes to Claude Sonnet 5.6 from Claude Sonnet 5.5, Claude Sonnet 5, Claude Sonnet 4.6, Claude Haiku 5.5, or Claude Haiku 4.5. The step has two parts: swap out any advisor that Claude Sonnet 5.6 rejects, and expect the advice to arrive encrypted. The checklists for Claude Sonnet 4.5 and Claude Sonnet 4 don't include it.